**`teammateMode`: `"tmux"`**

The value `"tmux"` for the `teammateMode` setting gives Claude Code agent team teammates split panes when you run Claude Code on macOS, Linux or WSL outside tmux and iTerm2. tmux must be installed, and you restart after changing the setting. The panes open in a separate tmux session. To watch them, copy the command from the `View teammates` line at the Claude Code prompt and run it in a second terminal. Agent teams are experimental.

```json
{
  "teammateMode": "tmux"
}
```